A food pantry treasurer is weighing a costly subscription that promises long lists of funders. She wonders whether a long list is what the pantry needs.

Justin Steele faced a similar purchase before he co-founded Kindora. In 2024 he co-founded Outdoorithm Collective, a nonprofit connecting urban families with nature experiences. It had $30,000 in the bank, dwindling fast, and hundreds of families waiting to go on trips.

The prospecting tools he found for locating funders were either prohibitively expensive or unhelpful. One platform cost him $4,000 and returned 3,000 matches with no meaningful filtering. "Structuring unstructured information is AI's superpower," Steele said. "How are you not using these models to make these matches?" According to Anthropic's case study, he then decided to build his own solution, which later grew into Kindora.